A commodity manager fears that an email to a new bidder could let slip what the plant paid last time, or which other shops are quoting.

Claude for Manufacturing's `supplier-quote-request` skill applies the outbound document check from `shared/secret-config.md` to every supplier email. It is the same check used on the request-for-quote package. After the drafts are emitted, the skill tells Claude to read each draft block alone and reject it if it holds any of these:

- any other supplier's name
- any unit price, PO number or total from purchase-order history
- a target price
- any rate from an `MFG_*` variable or the plant profile
- anything about other bids

So a draft to one finishing shop that mentioned last year's unit price from a purchase order, or named a rival bidder, would be rejected under this rule.